A person reporting a problem personally at Code with Claude 2026 is promised that their identity stays undisclosed to other attendees and to the individual involved, and that nobody will ask them to confront anyone. A companion can come along for support. Safety comes first in the sequence: staff see to it that the reporter is safe and out of earshot, possibly bringing in colleagues, and then ask for an account of events. These commitments come from the Code with Claude Code of Conduct.